Data gaps and inconsistencies are written down during the extraction work for a financial data pack, together with other contextual information. Claude notes how the transaction is structured and its rationale, the background of the management team, the risk factors and considerations, and the investment highlights stated in the source materials. This is the "Note key context" step in Phase 1 of datapack-builder, a skill in the anthropics/financial-services repository on GitHub.